A HorizontalPodAutoscaler scales a workload automatically based on metrics. The example Kubernetes Operations skill in plugin-dev's enterprise-devops sample plugin (anthropics/claude-plugins-official) shows one using `autoscaling/v2`, whose `scaleTargetRef` points to a Deployment named `api`. It keeps between 2 and 10 replicas and targets an average CPU utilization of 70.

```yaml
apiVersion: autoscaling/v2
kind: HorizontalPodAutoscaler
metadata:
  name: api-hpa
spec:
  scaleTargetRef:
    apiVersion: apps/v1
    kind: Deployment
    name: api
  minReplicas: 2
  maxReplicas: 10
  metrics:
    - type: Resource
      resource:
        name: cpu
        target:
          type: Utilization
          averageUtilization: 70
```